Premium pricing for fast mode reaches a Claude Managed Agents bill through a single agent setting. A developer who wants to know whether an agent's sessions will be charged the fast mode premium should look at the agent's `model.speed` value: `"fast"` is the value that brings the premium in. The standard per-model token rates alone don't describe the cost of such an agent. This rule is part of Anthropic's own session pricing, which doesn't cover Amazon Bedrock, where AWS handles billing.